**Five mistaken assumptions about workload authorization grants**

A workload authorization grant is a short-lived JWT that Anthropic sends to your OAuth authorization server so that an agent in Claude Managed Agents can get an access token for your MCP server. The feature is in beta and available by request. These assumptions lead teams astray.

*"We'll register Anthropic as a client and issue it a secret."* No client ID or secret accompanies the grant. The server has to take RFC 7523 JWT bearer requests without client authentication, let you examine the JWT's header and claims, and include `urn:ietf:params:oauth:grant-type:jwt-bearer` in `grant_types_supported`. Listing `urn:ietf:params:oauth:grant-profile:wag` under `authorization_grant_profiles_supported` is your choice.

*"Order in our metadata doesn't matter."* Anthropic discovers the token endpoint through MCP authorization metadata and picks the first authorization server in your protected resource metadata when there are several.

*"Every request will carry `scope`."* You tell each customer which scopes to request, yet the parameter can be missing. Check the caller against the requested scopes when they're present and against your default scope when they aren't.

*"A trusted issuer means a trusted agent."* Matching `iss` alone admits every agent in that customer's organization. Offer the customer one policy for all agents or a narrower one by `workspace` or `agent_id`, and enforce it on each caller. The pair `iss` and `sub` identifies an agent, and `nickname` must not be used for authorization.

*"The same verifier will handle Claude Tag."* It won't. The Managed Agents grant format is based on the Workload Authorization Grant draft specification, and Claude Tag's tokens are formatted differently. For those, follow the Claude Tag federated-access guide titled "Connect an authorization server".